**Q: I declared the wait tool with a time limit. Will the Claude API cut the wait off for me when time runs out?**

No. In the Claude Messages API, the wait tool (`type: "wait_20261101"`, `name: "wait"`) is what the model calls when it has nothing to do until a running tool call has a result. Its optional `max_wait_seconds` number sets the longest that one wait may last, from 1 to 86400 seconds. The model is told this limit, but the API does not enforce it, so your own code must end the wait.

```json
{"type": "wait_20261101", "name": "wait", "max_wait_seconds": 600}
```

Send your next request when a result is ready, or when `max_wait_seconds` or any `timeout_seconds` in the `wait` call's input has passed. Answer the `wait` call with its own `tool_result` in that request.